At a veterinary clinic software company, a developer has a written routine for turning appointment notes into discharge summaries: the order of steps, the house style, the common mistakes. She copies it into the chat by hand whenever a summary is due.

That routine belongs in an Agent Skill on Claude Platform, a directory that Claude draws on automatically when it is relevant. The place for it is the main body of the Skill's `SKILL.md` file, known as Level 2 instructions. This level holds procedural knowledge: workflows, best practices and guidance.

Level 2 loads when the Skill is triggered, which happens when a request matches the Skill's description. Its token cost is under 5k tokens. She writes the discharge routine once in the `SKILL.md` body, and conversations that never trigger the Skill carry only its name and description.